New hires arrive on Monday, and a training coordinator wants to build an orientation presentation from nothing. She would rather click her way to an empty canvas than remember a typed command.

The **Artifacts** page in Claude Desktop for Claude for Government is her starting point for Design and Slides, the beta feature that makes designs and slide decks with Claude:

1. Click **Artifacts** in the sidebar.
2. Under **Make something new**, click the **Slides** card. For a mockup, poster, or web page, click the **Design** card instead.
3. A blank deck or design opens beside a message box. Type there to tell Claude what to make.

She sees a card only for each type that her administrators turned on, so an organization with only Slides enabled shows no **Design** card. The feature requires Claude Desktop 6.6395.0 or later.